**Excluding the first calls from MCP Inspector load-test figures**

A load test against an MCP server can send traffic for an initial period without letting those calls count. In the MCP Inspector, this opening period matches the measured run in concurrency and rate, and none of its calls enter any figure, whether latency or error rate. Its length is given in seconds on a command that already has `--load`, through the flag `--load-warmup <sec>`.